**Single sign-on in Claude for Government**

Single sign-on in Claude for Government sends members through their agency's identity provider, for example Microsoft Entra, Okta or ADFS. The provider needs to support SAML 2.0 or OpenID Connect (OIDC). Setup has two sides. A tenant administrator first registers Claude for Government as an application in the identity provider, and then enters the provider's connection details on the Identity and access page.